**Q: I do a lot of research with Claude's web search. Some answers are excellent and others are shaky. What affects the quality, and how do I catch problems?**

One factor is the material Claude draws on. With web search results, the quality of Claude's responses depends on the underlying sources it references, so an answer is tied to how good those pages are. The way to catch problems is to check the original content behind the citations. Doing so helps you identify information that might be misinterpreted without the full context, and the original websites may include important details that Claude's synthesis did not carry over.